**`--bare` and explicitly supplied hooks**

`--bare`, Claude Code's fast-starting mode, doesn't run hooks even when you supply them yourself. Hooks passed with `--settings` don't run. Hooks that belong to a plugin loaded with a flag don't run, whether they are defined in its `hooks/hooks.json` or under its `hooks` manifest key. Agent SDK hook callbacks are skipped as well. Avoid bare mode for any run that needs these hooks.